**To be safe with both Entra token versions, can my Claude API federation rule rely on `azp` and assume it mirrors `appid`?**

No, since a token never contains both. Microsoft Entra ID puts the calling identity's client ID in `appid` on v1.0 tokens, and `azp` is absent from them. In Workload Identity Federation, a rule that matches on a claim missing from the token can never pass, so an `azp` condition rejects every v1.0 token.

Decode a token, check its `ver` claim, and match the client ID under the name that actually appears: `appid` when `ver` is `1.0`. Another option is matching on `oid`, the managed identity's object ID, which has the same value in v1.0 and v2.0 tokens.